**New here. When my session consults its advisor in Claude Managed Agents, where does that exchange happen, and will I always get readable text?**

The advisor is what a session can consult mid-turn once `advisor: {type: "enabled", model}` is set inside the `multiagent` configuration. Those consultations use consultation threads, which answers the "where" part of your question.

Readable text is one of two possibilities. Delivery of an advisor consultation comes in either plaintext or redacted form. If you are building something like a viewer that displays consultations, write it with both forms in mind, and avoid code that assumes plaintext every time.